**Agent view in Claude Code**

Agent view is a single screen for dispatching and monitoring Claude Code sessions that run in the background. It is a research preview, and this command opens it:

```
claude agents
```

It suits a set of independent tasks that you want to hand off, check at a glance, and step into only when a session needs you. You are the coordinator in this approach, and the sessions report their results only to you.